An engineering director at a health records vendor has developers who code with Claude in the terminal under zero data retention (ZDR) for Claude Code. Analysts now want desktop task help and cloud runs under the same agreement, and he is tempted to press the new button in settings himself.

With ZDR, the Business Associate Agreement (BAA) covers Claude Code (local mode) through ZDR. It doesn't cover Cowork, unified Claude, cloud sessions, cloud scheduled tasks, or Remote Control. The unified HIPAA configuration, an organization setting on Enterprise plans, can bring those in, with Cowork in local mode only.

The configuration is meant to replace ZDR for Claude Code, but applying it doesn't remove ZDR. He should contact his Anthropic account team before changing anything, and they will help with the switch. If he wants to keep existing access through ZDR, he shouldn't apply the configuration.